**Which uploaded files lost their contents?**

Files API users on self-hosted Claude Managed Agents should check, after a database restore, which files no longer have contents; `cma-server files audit` produces that list. Two more cleanup items remain. Creators of scheduled deployments that you paused decide which ones to unpause, so contact them. And anything clients wrote later than the backup hasn't vanished: it stays available until you drop the database with the `_upgraded` suffix, which you do when it's no longer needed.